**Can you walk me through the curl commands for testing remote approval with the Claude Code `webhook.ts` channel example?**

Use three terminals. A channel is a research preview MCP server that pushes events into a session. In the first, run `claude --dangerously-load-development-channels server:webhook` and press `Shift+Tab` until `⏸ manual mode on` shows. In the second, watch outbound messages:

```bash
curl -N localhost:8788/events
```

In the third, send Claude a message:

```bash
curl -d "list the files in this directory" -H "X-Sender: dev" localhost:8788
```

When a permission prompt appears in the stream, approve it using its five-letter ID:

```bash
curl -d "yes <id>" -H "X-Sender: dev" localhost:8788
```

The dialog in your Claude Code terminal closes, the `reply` tool runs, and Claude's answer shows up in the second terminal.